**Q: Where's the switch to make a Claude Data dashboard use my connection for everyone?**

The feature is called live sharing, and it's in beta. Open the artifact, go to its **Sources** menu, and select "Your access" next to each MCP connector. People in your organization can then see results from your connections instead of loading the data with their own.

Before you share this way, check what the dashboard shows. Live sharing runs on your access to the data source, so everyone you share it with sees the results, including people who have no access to that source. On Team plans live sharing is on by default. On Enterprise plans it's off by default, and Owners and Primary Owners manage it in Organization settings > Artifacts under **Data**.